Asynchronous business workflows that needed human approval resumed correctly after an overnight wait, according to one customer's evaluation quoted by Anthropic. In that same evaluation, the agents ran in a closed VPC (virtual private cloud) that had no internet access. The service under test was Claude Managed Agents for Amazon Bedrock, which the customer ran within its existing AWS controls, among them IAM roles, VPC endpoints and endpoint policies.